Marta is building a trip-planning assistant in TypeScript. While Claude is working through flight lookups, her app learns that the traveler has changed the budget. She has been copying the whole message array by hand just to put one note on the end.

The Anthropic TypeScript SDK has a method for this. Its tool runner, `BetaToolRunner`, is the object returned by `anthropic.beta.messages.toolRunner()`, and it holds the conversation while tools are executed. `BetaToolRunner.pushMessages()` adds messages to that conversation history. Each message is passed as its own argument, so Marta can add one message or several in a single call:

```ts
runner.pushMessages(
  { role: 'user', content: 'The budget is now lower. Prefer economy fares.' },
  { role: 'assistant', content: 'I understand, let me factor that in.' },
);
```

Both messages join the runner's history, so she can delete her array-copying code.